`input_tokens_per_minute` and `input_tokens_per_minute_cache_aware` are two rate limiter types in the Claude API's beta workspace rate limits. They differ in how they treat cache reads, meaning input tokens read from the cache. The `input_tokens_per_minute` type counts every input token, cache reads included. The `input_tokens_per_minute_cache_aware` type does not count cache reads.